**How detailed do my instructions need to be for Claude in Chrome to use Google Calendar? Do I have to spell out every click?**

For Google Calendar, a short command is enough. Claude in Chrome, the extension that lets Claude read, click, and navigate websites, has built-in knowledge of how to navigate popular platforms, including Slack, Google Calendar, Gmail, Google Docs, and GitHub. Simple commands like "schedule a meeting" or "update the doc" work on them without detailed step-by-step instructions. Anthropic calls this capability enhanced site navigation and is continuing to expand Claude's site-specific capabilities. Claude in Chrome is available on Pro, Max, Ultra, Team, and Enterprise plans.